**One upstream firehose, many MCP subscribers**

Some upstream systems send everything, whatever the subscribers asked for. A PagerDuty webhook, for instance, fires for each incident. A Model Context Protocol (MCP) server can emit such an event once, with no subscription ID, and let the SDK work through the active subscriptions for its name: the `match` hook filters by `severity`, and afterwards the `transform` hook redacts fields per subscriber. SEP-3415 (Events Extension, 2026-10-05) names this pattern broadcast emit in its non-normative SDK guidance, with this Python sketch:

```python
# Broadcast emit: the SDK calls match and then transform per active subscription.
async def on_pagerduty_webhook(payload):
    server.emit(Event(
        name="incident.created",
        data={"incidentId": payload["id"], "severity": payload["severity"], ...}
    ))
```